**Q: I know switching models or changing top-level `effort` resets the prompt cache on the Claude API, but I need to do it anyway. When does it hurt least?**

Make the change at a point where the cache is already going to break. There are two such points: the first request after a compaction, and the boundary between conversations.

Be precise about the compaction case. The request that triggers the compaction is the wrong place; the change belongs on the first request after it. Elsewhere in a conversation, a model switch loses the cache because caches are per-model, and a top-level `effort` change should be treated as starting the cache over.